**`workspace` as a reserved MCP server name**

`workspace` became a reserved server name for MCP (Model Context Protocol) servers in Claude Code 2.1.128, released on May 4, 2026. The reservation affects configurations that were already in place: an existing MCP server that carries the name `workspace` is skipped, and Claude Code shows a warning about it.